An engineer has just left a taxi-dispatch startup, and the team wants to replace the secret that links Claude to the internal dispatch tools. Riders book around the clock, so nobody wants live connections dropped. With MCP tunnels on Claude Platform (research preview), which route traffic to privately hosted MCP servers, the swap needs no interruption.

1. On the tunnel's detail page in the Claude Console, click **Rotate token**. The current tunnel token becomes invalid and a new one is issued.
2. Redeploy the tunnel stack, the software running in the startup's network, with the new value.
3. Let the old connections drain.

The sequence works because rotating the token leaves already established cloudflared connections intact. Rotation requires the admin role in the organization; the developer role can view tunnel details but cannot change them.